The scoring software for a regional bowling league is written in a niche language, and its maintainer is about to bolt on a second runtime just to get weekly match recaps from Claude. A simpler route exists. When a language has no official Anthropic SDK, or when a developer needs raw HTTP requests, the Claude API can be called directly by sending a JSON body to `https://api.anthropic.com/v1/messages`. cURL shows the whole request:

```bash
curl https://api.anthropic.com/v1/messages \
  -H "Content-Type: application/json" \
  -H "x-api-key: $ANTHROPIC_API_KEY" \
  -H "anthropic-version: 2026-10-21" \
  -d '{
    "model": "claude-opus-5-6",
    "max_tokens": 16000,
    "messages": [
      {"role": "user", "content": "Write a recap: the Pin Pals beat the Alley Cats 3 games to 1."}
    ]
  }'
```

The league software can run this command, or reproduce the same URL, three headers and JSON body with whatever HTTP facility its language has. The reply to this non-streaming request is JSON.